Anthropic's pre-built document Skills, the Agent Skills for PowerPoint, Excel, Word and PDF, are active on claude.ai whenever a user creates documents. They require no setup on the user's part. This contrasts with custom Skills on claude.ai, which a user uploads as zip files on a Pro, Max, Ultra, Team or Enterprise plan with code execution enabled.